**Use connector default, and changing a Microsoft 365 tool limit**

**Use connector default**, shown as **X** in a tool's row, undoes the limit an admin chose for a tool in Claude's Microsoft 365 connector on a Team or Enterprise plan. Turning on a tool that's blocked uses different buttons: select **Always ask** or **Always allow** for it. Beyond the limit the organization sets, members can choose something stricter for themselves.